**Q: Our fleet installs the AWS CLI in a custom directory. How does Claude Desktop find it, and can I pin the binary?**

With an Amazon Bedrock named profile, Claude Desktop on 3P (third-party inference) needs the AWS CLI to run `aws sso login`. It searches the launch environment's `PATH`, the user's login-shell `PATH`, and standard install locations such as `/usr/local/bin` and `/opt/homebrew/bin` on macOS.

You can pin it. Set `inferenceBedrockAwsCliPath` to the absolute path of the executable. Use this key when the CLI is installed somewhere else, and also when you want every device to use one specific binary. In the in-app configuration window, the optional **AWS CLI path** field is shown for the named-profile approach.